**We set up a second MCP tunnel on Claude Platform by copying the cert files from our first one, and its proxy reports `tls handshake failed`. What should I go through?**

That log line means Anthropic rejected the proxy's certificate during inner TLS, the TLS connection from Anthropic to your proxy. MCP tunnels are in research preview, and there are three things to verify:

1. The server certificate is still within its validity period.
2. Its Subject Alternative Name (SAN) matches `*.<tunnel-domain>`, using this tunnel's domain.
3. The signing CA is registered with Anthropic for this tunnel.

With copied files, look closely at the last two. Both are checked against the tunnel that is failing, so compare the SAN with the new tunnel's domain and confirm the CA registration on the new tunnel.